Someone on Claude's Free plan can have Claude create an artifact in a chat, such as a small interactive tool, but cannot have it hold data or link it to their apps. Those two abilities come with the Pro, Max, Ultra, Team, and Enterprise plans. The features in question are storing data in an artifact and connecting your apps to an artifact, and both have the same five-plan availability.